**When a safety check changed an integer into a float**

The value `9007199254740992.0` was what the scratch TypeScript port of toml 0.10.2 (Translation B) wrote for `2**53`, because its `Number.isSafeInteger` gate silently turned a TOML integer into a TOML float. Python writes `9007199254740992`, and so did the rulebook port (Translation A) using `Number.isInteger`. An explicit row in rulebook section S2 already covered the case: beyond MAX_SAFE_INTEGER, add a TODO marker and translate as number. B's extra `bigint` support was judged out of scope but harmless. The verdict of the run1-toml difference report in Anthropic's `code-migration-kit-with-claude-code` repository was "rulebook right".